**Briefing, intake or update: which litigation-legal command fits**

The `matter-briefing` skill in the `litigation-legal` plugin of Anthropic's claude-for-legal repository reads a matter's records and does not write to them. It points to two other commands for work that falls outside a briefing. In the commands below, `[slug]` is the matter's identifier.

| Situation | Command | Reason |
|---|---|---|
| You need a read on one logged matter | `/matter-briefing [slug]` | It reports on the existing record |
| The matter is not in `_log.yaml` | `/litigation-legal:matter-intake` | Intake runs the conflicts check and sets up the matter workspace |
| `last_updated` is more than 30 days old | `/litigation-legal:matter-update [slug]`, after the meeting | It captures what was discussed |
| You want to re-triage | `/matter-update` with field changes | The briefing skill reads and doesn't write |

These handoffs differ in force. The route to intake is a refusal. The skill describes its conflicts gate as unbypassable and tells Claude to check `_log.yaml` for the slug before briefing. Its scripted refusal includes the sentence "I won't build a briefing on a matter that hasn't been intaken — the conflicts check is the gate."

Staleness does not stop the briefing. Claude is told to produce it, mark it stale at the top, and suggest the update command for after the meeting.

Two further limits stay with the briefing skill itself. It does not predict outcomes, since the risk rating is a captured judgment and not a forecast. It also does not recommend strategy: it surfaces questions, and counsel answers them.